**Q: I'm guessing Claude API federation rules follow the usual pattern, POST to the collection to create and GET to list. Did I get that right?**

You did. The Claude API's beta reference lists Create Federation Rule and List Federation Rules on one path:

```
POST /v1/organizations/federation_rules
GET /v1/organizations/federation_rules
```

What may differ from your expectations is the credential. Both calls require an OAuth access token carrying the `org:admin` scope, and neither accepts an Admin API key, not even the read-only list. To get a suitable token, run `ant auth login --scope org:admin` or use a workload identity federation rule.